**Q: Our Workspace Policy event shows `human_review` with `"default": "enabled"`. Did that just turn human review on for all our Workspaces?**

No. In an `org_workspace_policy_updated` activity from the Compliance API (`GET /v1/compliance/activities`), the `default` value belongs to the `optional` form of `human_review`:

```json
{ "type": "optional", "default": "enabled" }
```

It is the policy's default human review setting, and it neither restricts nor changes any Workspace. The possible values are `"disabled"`, `"enabled"` and `"unspecified"`. Because the type is `optional`, a Workspace may have human review on or off whichever default is recorded.

A policy that actually requires a setting looks different. It uses type `required_enabled` when Workspaces that retain inference data must have human review on, or `required_disabled` when they must have it off.